**`name` rules for a global entry point tool**

The `name` of an MCP tool marked as a global entry point, the mark that lets people open an MCP App from Claude's Artifacts page, should avoid three patterns: two underscores in a row, two dots in a row, and a dot next to an underscore. With any of them, Claude still lists the app, but opening it from the entry point can fail. This name has none of the three:

```json
"name": "open_studio"
```